The quality-reference cell is a declared model-and-effort combination in an eval-driven Claude cost-reduction search, and it is the sanctioned way to buy information outside the model×effort walk. That walk probes cells, meaning pairings of model and effort level, until its stopping condition is met. After that point, probing additional cells "to be sure" is not warranted. Any spending on information beyond the walk goes through the declared reference cell.